Section 5.5 of the NIH/FDA clinical trial protocol template in Anthropic's Clinical Trial Protocol skill suggests stating the target study sample size by gender, by race and ethnicity, and by age. It also suggests identifying the anticipated number of people to be screened, including women and minorities, in order to reach the target enrollment. These figures can be placed in Section 5.5 itself or in the manual of procedures (MOP), and they should be consistent with the information in Section 9.2, Sample Size Determination.